**`data/tls.crt`, `data/tls.key` and the other copied items**

`data/tls.crt` and `data/tls.key` are two of the four items that an added Docker Compose host of a Claude Enterprise MCP tunnel receives from the first host, the one set up first. The other two are `docker-compose.yaml` and `config/`. Once the TLS files are in place, give both of them owner `65532` and mode `0600`. Delete any transfer copy that was made along the way.